**Blocked, but under which rule?**

Chidi supports an accounting team whose Cowork tasks run in **Automatically approve**, Cowork's name for Auto mode, where a classifier decides tool calls. His dashboard counts blocked calls, and he has been messaging colleagues to guess the reasons.

Cowork's OpenTelemetry monitoring (Team and Enterprise plans) can report the rule. On the `tool_decision` event, logged for each tool permission decision, `classifier_category` is the built-in rule that the classifier names when it blocks the call, such as `"data_exfiltration"`.

Two conditions apply. Claude Desktop 3.1623.0 and later send the attribute, and it is sent when content capture, the setting for what content events carry beyond metadata, includes `toolDetails`. An admin sets **Content capture** under **Organization settings > Data and privacy > Monitoring**. Chidi then groups events whose `classifier_verdict` is `"block"` by `classifier_category`.